**Torn between Claude Sonnet 5.6 and Claude Haiku 5.5 as the replacement for the older Claude model behind our ticket classifier. I figured the release notes would show how they stack up. Wrong place?**

Yes, go to the Models overview instead. In the Claude Platform documentation, that is the page Anthropic directs migrating developers to for performance comparisons between models. The Claude Platform release notes have a different job, which is tracking API updates. A sensible order for your classifier is to compare the two candidates in the Models overview, choose one, and then follow either the Claude Sonnet 5.6 migration guide or the Claude Haiku 5.5 migration guide.